A person who wants a lengthy Claude chat to continue with fewer interruptions should check that code execution is enabled. With it on, Claude responds to a nearly full context window (its working memory for one conversation) by condensing the earlier messages into a summary and continuing from there. This behavior is called automatic context management. Users without code execution enabled don't get it, and even with it, uncommon cases like a very large first message can still reach the limit.